**Q: I'm scripting a test of Anthropic's computer-use-demo from claude-quickstarts. After I start the container, how can my script tell when the web app is up instead of sleeping for some guessed number of seconds?**

Poll Streamlit's health endpoint. The demo's `verify` skill does this right after its `docker run` command:

```sh
until curl -sf localhost:18501/_stcore/health >/dev/null; do sleep 1; done
```

The loop requests `/_stcore/health` once a second and exits when the request succeeds. Port 18501 is used because the skill starts its `cu-verify` container with the mapping `-p 18501:8501`, so the Streamlit app is reached on host port 18501.